**Size limit of the `settings` document**

The `settings` document accepted by `POST /v1/organizations/claude_code/managed_settings/rbac_group_default` can be at most 1 MiB. This document is the JSON object of default Claude Code managed settings. Its size is measured as compact JSON, with non-ASCII characters written as Unicode escapes. The endpoint belongs to the Claude Code Managed Settings API, which is in beta and available to Claude Enterprise organizations only.